**Reviewing a pull request of values files for 0.20.0**

*Question:* A teammate sent me copied Helm values files for our Kubernetes upgrade of self-hosted Claude Managed Agents to 0.20.0. What should I look for in review?

*Answer:* Check two things. Every copy, the server file `cma-server-values.yaml` and each sandbox file such as `cma-values.yaml`, needs this line at the top level:

```yaml
release: 0.20.0
```

A file without it makes `helm upgrade` fail, so that error is at least visible. The second mistake is quieter. Search each copy for `image.tag`, `image.reference` and `image.references`, and wherever one is set, confirm that it points to the newly built images. A value left on the old images keeps those images running even if Helm reports success.